**Code review flagged the order of my `except` clauses for the Anthropic Python SDK. Isn't the order just style?**

The order changes behavior, since a broad branch placed early catches errors meant for a narrow one. When calling the Claude API, go from narrow to broad, as in this pattern for the latest SDK version:

```python
client = anthropic.Anthropic()

try:
    client.messages.create(
        model="claude-opus-5-6",
        max_tokens=1024,
        messages=[{"role": "user", "content": "Draft a haiku"}],
    )
except anthropic.EnforcedSpendLimitReachedError as e:
    print("Spend cap hit:", e.api_message)
except anthropic.RateLimitError as e:
    print("Other 429:", e.request_id)
except anthropic.APIConnectionError:
    print("No response")
except anthropic.APIStatusError as e:
    print(e.status_code, e.type)
```

The first branch matches one error code, `enforced_spend_limit_reached`, which the Messages API returns with a 429. The second takes any other 429, the third covers failures with no response, and the last receives every other error response.